Parents using a school newsletter tool began seeing the same paragraph twice, always after the Rust backend had lost and regained its connection to the drafting agent. The reconnect code reopens the Managed Agents session stream (beta) and then processes everything it reads from the session's history.

The history is the cause. With `events` set to `client.beta().sessions().events()`, the call `events.list(&session.id).auto_pager()` returns the events missed during the drop and also the ones that the backend processed earlier. Replaying all of them repeats the work.

The fix is a record of handled event IDs that survives the reconnect:

```rust
let mut handled = std::collections::HashSet::new();
```

Add an event's ID when handling it, and skip any event whose ID is already in the set. Reading the history remains necessary, since `events.stream(&session.id)` delivers only later events.